To save time, a developer of a Claude-powered warehouse support bot makes three edits before rerunning her eval: a friendlier tone, a clearer stock-check tool description, and a shorter answer format. The score drops, and she has no idea which edit to undo.

Hill-climbing improves an app through rounds of change and measurement against a fixed eval, and each round should test one idea. An idea here is one hypothesis about why cases fail. Stacking unrelated edits hides which part did the work when the score rises, and which part to revert when it falls.

The limit applies to hypotheses, so a patch may still touch several places. If she believes cases fail because the bot skips the stock check, one round can edit both the tool description and the related prompt line. Tone and format are separate ideas and get their own rounds.